`claude mcp add` and `/plugin` are the Claude Code CLI's commands for MCP servers and plugins: the first adds a server (a `.mcp.json` file is the alternative), and the second manages plugins. Their counterparts in the Claude Desktop Code tab are graphical. MCP servers go through the Connectors UI, which covers local and SSH sessions, or through the shared configuration files, and plugins go through the Plugin manager UI.